Adding up daily distinct counts would count the same person or session twice, so a multi-day project report in the Claude API avoids it. Each such field is handled as its own description states: exact recomputation over the window, an approximation with typical error under 2%, null, or a per-day sum for creation-event counts, which is exact because days cannot overlap. Addable counters are totaled, giving one row per entity. This is rollup mode on the beta Get Project Usage endpoint (Claude Enterprise, `read:analytics`), enabled by sending the inclusive UTC date `starting_date` (YYYY-MM-DD, 2026-01-01 or later) in place of `date`.

```
GET /v1/organizations/analytics/projects?starting_date=2026-02-01&ending_date=2026-03-01
```